"Create tag" is the button an Owner in a Claude Enterprise organization clicks to define a new project tag, a category for reporting spend. The next step is entering a name, like `cost_code`. Tag names are lowercase with no spaces, and a name can't be changed later. Claude shows `cost_code` as "Cost code," but CSV files and the APIs (in beta) use the name exactly as it was entered.